Changing, keeping and un-setting a value for Claude in Slack each call for a different request shape. To change a value, send the new one. To keep it, leave the setting out. To have the channel or workspace inherit it again, send `null`; a stored reply mode and a stored restricted runner pool environment can't be cleared this way and return `400`. A single rejected setting means that nothing in the request is stored. These rules govern settings updates in the Claude Tag API, a beta for Claude Enterprise organizations only.